**Fixed thinking budget plus a prefilled reply: what will the migrate skill turn these into?**

*Our extraction service sets a token budget for thinking in one call, and in another it starts the assistant message for Claude to steer the format. I'd like to know the outcome before running anything.*

Both patterns are covered by `/claude-api migrate`, the `claude-api` skill's subcommand for moving code to a newer Claude model.

The thinking configuration is treated as a breaking parameter change and converted to adaptive thinking:

```text
thinking: {type: "enabled", budget_tokens: N}   (before)
thinking: {type: "adaptive"}                    (after)
```

Starting the assistant message yourself is called prefill. The skill converts assistant-message prefill patterns to structured outputs where applicable. That qualifier matters, so don't count on every prefill being replaced. The skill explains each edit and its reason as it works.